# Lengthening an in-app sign-in token for SSH sessions

A turn in a Claude Desktop SSH remote session can still start on a token close to expiry, because with an in-app sign-in the app fetches a replacement when the old token nears expiry or is refused. A longer lifetime makes this rarer but can't rule it out. The lifetime can be changed only by the issuer, meaning the identity provider or cloud provider behind single sign-on or another in-app sign-in. In Google Cloud, the workforce pool's session duration (default 1 hour) sets it for Workforce Identity sign-in.